**A revoked entry on the correct MCP tunnel after deployment**

Requests fail on any Claude Enterprise MCP tunnel install that still uses a revoked certificate authority (CA). After deploying a corrected domain or ID with a setup-issued server certificate, an Owner or Primary Owner may see the install's fingerprint marked revoked under **Certificates** on the correct tunnel. Note that old fingerprint, because it is the one to use in the fingerprint comparison and when credentials on the wrong tunnel are revoked. The fix, which shouldn't wait, is to replace the CA that setup created.